A team lead set up her project so that Claude Code may not run shell commands, using a permission rule that denies the Bash tool. A week later, a teammate asks Claude to keep watch on something with the Monitor tool and gets refused:

```
Permission to use Monitor has been denied: it runs code as Bash does, and a rule denies Bash.
```

The teammate is puzzled, because nobody wrote a rule that mentions Monitor. The message supplies the link: Monitor runs code as Bash does, so in Claude Code a permission rule that denies Bash can also block the Monitor tool. The place to look is therefore the rule that denies Bash, and the teammate takes the question to the lead who wrote it.